**Q: I assume that changing one ticket in the Zoom Events API means a PUT to the ticket's URL. Is that right?**

No, the update uses PATCH. A single ticket in the Zoom Events API is addressed by its event ID and ticket ID, and the Zoom plugin's Events reference, in Anthropic's knowledge-work-plugins repository, lists three methods on that path:

```
GET    /zoom_events/events/{eventId}/tickets/{ticketId}
PATCH  /zoom_events/events/{eventId}/tickets/{ticketId}
DELETE /zoom_events/events/{eventId}/tickets/{ticketId}
```

GET retrieves the ticket under the operation ID `getTicketDetails`. PATCH updates it under `Updateticket`, which is spelled with a capital U and a lowercase t. DELETE removes it under `deleteTicket`. The reference lists no PUT operation for an individual ticket. The base URL for all three calls is `https://api.zoom.us/v2`.